Reading and writing a ledger that no dispatcher uses is the outcome the policy tool in the claude-quickstarts `openshell-policy/` demo is built to avoid. Instead of falling back to defaults, it stops with exit code 2 and the message `no config at ...`. The make targets avoid this by setting `AGENTPOLICY_CONFIG` to `state/demo/agentpolicy.yaml`. A command typed by hand needs either that variable or `openshell-policy/` as its working directory. The tool that behaves this way is `agentpolicy`.